**Chatting with Claude already helps me. Why learn to "work agentically"?**

*I get plenty out of a normal back-and-forth chat, so I'm not sure what that part of the Claude Academy science course adds.*

A chat has a built-in limit: you steer every step, so the AI saves you time only while you are there. "Learn to work agentically", a section of AI Fluency for Scientists (beta) on Claude Academy, deals with that limit by showing how to hand over a whole workflow and how to tell whether the result can be trusted. You finish the section with two things: a tested skill that does part of your work the way you would do it, and an agent that reports on your field every week.